# Worked example: inspection of the Claude Office add-in stopped working on a Mac

An admin inspected the Claude Office add-in in Excel for Mac last week. Today, right-clicking in the task pane no longer offers **Inspect Element**. The debug command of Anthropic's `claude-for-msft-365-install` plugin covers this case.

**First suspect: an Office update.** The **Inspect Element** item depends on a setting called `OfficeWebAddinDeveloperExtras`, which the plugin calls gate 1 of three. According to the plugin, Office updates silently reset it. The remedy is to quit the Office app and write the setting again:

```bash
defaults write com.microsoft.Excel OfficeWebAddinDeveloperExtras -bool true
defaults write com.microsoft.Powerpoint OfficeWebAddinDeveloperExtras -bool true
defaults write com.microsoft.Word OfficeWebAddinDeveloperExtras -bool true
```

**Next symptom.** Suppose the admin then opens Safari's Develop menu and reads *"No Inspectable Applications"*. The plugin gives two explanations for that message.

One is that Excel was not fully quit when `defaults write` ran. The fix is to kill the process and relaunch Excel:

```bash
pkill -f "Microsoft Excel"
```

The other is that gate 3, the macOS Developer Tools allowlist, is closed. On macOS Sonoma and later, the admin opens System Settings → Privacy & Security → Developer Tools and turns on **Terminal**. With that toggle off, Safari keeps showing *"No Inspectable Applications"* even when the Office setting is in place and Safari's Develop menu is enabled, so repeating the `defaults write` lines would not clear the message in that situation.